Before approving time to link the maintenance system to Claude, a maintenance manager at a bottling plant wants a plain list of what his team goes without if they skip the job.

For the `breakdown-diagnosis` skill of the Claude for Manufacturing plugin, the list has three items. When it runs without a connector to a CMMS, the maintenance management system (Limble is the plugin's worked example), the skill loses:

- live asset records
- open maintenance work orders
- the current PM plan, meaning the preventive maintenance schedule

In that state the skill works from the maintenance export. The manager can weigh those three losses against the effort of adding a CMMS, which is done through `custom-connector`. If a filler fails tomorrow and no connector is live, the skill will not have that filler's live record, its open work orders or its current PM plan.